Samuel is building his first plugin in a local folder. He wants to try it for an afternoon without publishing it anywhere, and without it lingering in later sessions.

Starting Claude Code with `--plugin-dir` fits, because the plugin loads for that session only. It receives an id ending in `@inline`. Three other routes produce the same id and the same session-only behavior: the `--plugin-url` flag, the `CLAUDE_CODE_PLUGIN_DIRS` variable, and an Agent SDK app passing the `plugins` option.

An `@inline` plugin is on for the session by default, with two exceptions. The plugin's manifest may set `defaultEnabled: false`, or a settings file may set `"<name>@inline": false`, where `<name>` is the manifest's `name`. If Samuel's plugin stays off, he should check those two places. He needs to supply the flag again whenever he starts a new session this way.